`/feedback` is a slash command in the Salesforce Development plugin from the Claude marketplace. It records a quick satisfaction rating on a scale of 1 to 5 and stores it as local usage telemetry. The plugin's listing describes the command as "Manual-only — never dispatched by the model," so a rating is recorded through it only when the user runs it.